**Which Zoom scopes handle creating, editing and removing workspaces, and which one just lets me see them?**

Changes to a workspace are admin-only in the Zoom plugin's granular-scopes reference, which lives in Anthropic's knowledge-work-plugins repository. Create a workspace uses `workspace:write:workspace:admin`, Update a workspace uses `workspace:update:workspace:admin`, and Delete a workspace uses `workspace:delete:workspace:admin`.

Viewing is handled by `workspace:read:list_workspaces` or `workspace:read:list_workspaces:admin`. That pair is listed for three Zoom Workspaces endpoints: List workspaces, Get a workspace, and List workspace additional information with time range. Even fetching one workspace goes through the `list_workspaces` scope, despite the plural name.